Settings such as language, timestamps and profanity filtering for a synchronous Zoom transcription have their own named fields. The common ones are `language`, `word_time_offsets`, `channel_separation`, `timestamps`, `output_format`, `profanity_filter` and `diarization`. All seven go in the `config` field of a `POST /aiservices/scribe/transcribe` request to Zoom AI Services Scribe, as the scribe skill's API reference in the partner-built Zoom plugin (Anthropic's knowledge-work-plugins repository) describes them.